**Q: Wiring up the Redis session store example in the Claude Agent SDK for Python. Does any `redis.Redis()` client work?**

Only an async client created with `decode_responses=True`. The reference `RedisSessionStore`, a `SessionStore` adapter that keeps transcripts in Redis, calls `json.loads` on every element returned by `LRANGE`, and it expects those elements as `str`, not `bytes`. Import the client from `redis.asyncio`, build the store, and hand it to `query()` through `ClaudeAgentOptions(session_store=store)`:

```python
import redis.asyncio as redis
from claude_agent_sdk import ClaudeAgentOptions, ResultMessage, query

from redis_session_store import RedisSessionStore

store = RedisSessionStore(
    client=redis.Redis(host="localhost", port=6379, decode_responses=True),
    prefix="transcripts",
)

async for message in query(
    prompt="Hello!",
    options=ClaudeAgentOptions(session_store=store),
):
    if isinstance(message, ResultMessage) and message.subtype == "success":
        print(message.result)
```

The import refers to your own copy of the adapter, which is unpackaged reference code.